**Developer API key on Claude Platform: 404 for flagged messages**

On Claude Platform, the Developer API key is a credential that the Safety Cases API won't accept for a message read, which is a request to read a flagged message. Such a request comes back with a 404 error. The correct credential is an access token for flagged messages. Look at `ANTHROPIC_API_KEY` and `ANTHROPIC_AUTH_TOKEN` as well, and unset whichever one contains a different credential. For example, if the first variable holds the Developer API key:

```bash
unset ANTHROPIC_API_KEY
```